The lone IT administrator at a regional logistics firm looks after several different Amazon Web Services (AWS) products. Before connecting an AI assistant to them, he has two questions: will it cover only one or two services, and can it change things or only look at them?

The Claude marketplace listing for the AWS API MCP Server addresses both. According to that listing, the server "acts as a secure bridge, enabling creation, updates, and management across all AWS services." The stated scope is every AWS service rather than a chosen few, and the stated actions include creating resources, updating them and managing them. The description "secure bridge" is the listing's own wording for the server's role between an AI assistant and AWS. The assistant does this work using AWS CLI commands, the command-line instructions for AWS.